**"Campaign SDK Ready Gate" in the Zoom plugin**

"Campaign SDK Ready Gate" is a short pattern for the Zoom Contact Center web Campaign SDK, included in the contact-center skill of the partner-built Zoom plugin for Claude (anthropics/knowledge-work-plugins). It registers a listener on `window` for the `zoomCampaignSdk:ready` event. The handler returns early if `window.zoomCampaignSdk` is missing, and otherwise it calls `window.zoomCampaignSdk.show()`.

```javascript
window.addEventListener("zoomCampaignSdk:ready", () => {
  if (!window.zoomCampaignSdk) return;
  window.zoomCampaignSdk.show();
});
```